**Second scan errored exactly like the first. Keep trying?**

*I got a fresh content scan of unchanged plugin files through the Claude Plugins API, and it ended `errored` again with an identical `reason`. I was going to loop the upload until it goes through.*

Drop the loop. When a new scan of the same files ends `errored` with the same `reason` as before, do not upload those files again. Contact support instead. For example, suppose a version's `content_scan` was `errored` with `scan_did_not_finish`, you got a new scan of those files, and it also ended `errored` with `scan_did_not_finish`. That is the point to stop. In automation, keep the earlier `reason` so that you can compare the two.